To point a HubSpot social post at, say, an Instagram account, the platform name is the wrong value to send. The post needs the HubSpot Social account ID. Calling `GET /marketing/v3/social/channels` lists connected accounts; the entry whose `type` matches (`INSTAGRAM`, `FACEBOOK`, `TWITTER`, `LINKEDIN`) has an `id` field, and that value becomes the post's `channelId`. The lookup is described in the social-content-engine skill of Anthropic's Small Business plugin.